The `/feature-dev` command runs Feature Dev, a plugin from the Claude marketplace. It is followed by a description of what the user wants to build:

```
/feature-dev Add user authentication with OAuth
```

The description can also be left off. Running the command alone starts the plugin's guided workflow:

```
/feature-dev
```